Sometimes the right move for an Owner checking a Claude Enterprise MCP tunnel is to leave all certificates unrevoked and contact the organization's Anthropic account team, while still reviewing every token. This holds only if a running proxy might still serve a certificate authority (CA) whose fingerprint you never recorded, and that CA stems from a lost CA, a failed or incomplete replacement, a return to the old CA, or a previously connected install with blank or unlisted fingerprint output. The rule sits in **Allow for a CA that you have no record of**.